Samuel stepped away for coffee while a group of Claude Code instances audited his weather app. When he came back, the list below his prompt no longer showed any of them, and he worried they had quit.

They had not. He was running an agent team, the experimental Claude Code feature (enabled with `CLAUDE_CODE_EXPERIMENTAL_AGENT_TEAMS=1`) in which a lead session coordinates teammates, and the list is the agent panel. An idle teammate's row stays in the panel as long as any teammate or subagent is still working, which lets Samuel select it to review its transcript or send it more work.

Once every agent in the panel is idle, the idle rows hide after 30 seconds. A hidden teammate stays running and addressable, and its row reappears on that teammate's next turn. Samuel's teammates had all gone idle while he was away.